# Rollout Plan: Moving a Production Agent to Fast Mode

**Starting point.** A coding assistant runs on Claude Managed Agents (beta) through the Python SDK. Its agent, the saved and versioned configuration that sessions reference, has the ID `agent_abc123` and was created with the string shorthand `model="claude-opus-5-5"`. A plain string means `standard` speed.

**Step 1: confirm model and platform.** In Managed Agents, `speed: "fast"` works for Claude Opus 5.5 on the Claude API and on Claude Models on Google Cloud (Anthropic managed). Claude Opus 5 has it on the Claude API alone. The team deploys on both platforms, which makes Claude Opus 5.5 the model that covers both.

**Step 2: switch from string to object.** A string has no room for settings, so the configuration needs the config object. It holds `id` and can add `speed`, `effort` (a level such as `"high"`) and `inference_geo` (`"us"` or `"global"`). Only the first setting is needed here:

```python
model = {"id": "claude-opus-5-5", "speed": "fast"}
```

**Step 3: hold production steady.** How session create refers to the agent determines which version runs. The bare string `agent="agent_abc123"` follows the latest version, so production would pick up the change as soon as it became the latest. Before updating the agent, production moves to a pinned reference that names the version in use, here version 3:

```python
agent = {"type": "agent", "id": "agent_abc123", "version": 3}
```

**Step 4: trial, then promote.** Staging keeps the bare string and therefore exercises the newest version. When the team is satisfied, it raises `version` in the production reference. Neither form overrides any field of the agent; they differ only in which version is selected.